**How to prepare a support team's process for ticket routing with Claude**

Automating ticket routing with Claude starts with understanding the ticketing system that already exists.

**Step 1: Investigate current practice.** Ask the support team these questions:

- Which criteria decide the SLA (service level agreement) or service offering that applies to a ticket?
- Does routing determine the support tier or product specialist that receives a ticket?
- Which automated rules or workflows already run, and when do they fail?
- What happens to edge cases and ambiguous tickets?
- How are tickets prioritized?

**Step 2: Define user intent categories.** An intent category names what the customer wants. A sample set of twelve is technical issue, account management, product information, user guidance, feedback, order-related, service request, security concerns, compliance and legal, emergency support, training and education, and integration and API. Break each into subcategories. Account management, for instance, can hold password reset, account access issues, billing inquiries and subscription changes. Spend real effort here, because Claude's routing effectiveness rises in direct proportion to how clearly the categories are defined.

**Step 3: List the criteria beyond intent.** Urgency, customer type, SLAs and language can all affect where a ticket goes and how soon it is handled. Consider each when building the automated system.

**Step 4: Gather the prerequisites.** Install the Anthropic SDK, obtain a Claude API credential, confirm access to the ticketing system and familiarity with it, and collect a sample of historical tickets for testing.